**Q: One of our deployment targets has no support for system-role entries inside `messages[]`. Are mid-chat app instructions impossible there?**

They're still possible. Where the Claude model or the platform doesn't accept a mid-conversation `role: "system"` message, put the operator instruction in a `<system-reminder>` block within a user turn of the Claude API request. For prompt caching it behaves like the system-role message: the text comes after the conversation history, so the cached prefix stays usable.

The trade-off is trust. A `<system-reminder>` block is user-turn text, and anything that writes to user-visible input can forge it, whereas `role: "system"` can't be spoofed. Treat it as the fallback, and send the system-role message wherever support exists, such as Claude Opus 5.6 on a supporting platform. Make that choice from the model ID and the platform.